**Q: I'm cataloguing the errors my Claude Managed Agents integration might hit. What triggers `workflow_run_open`, and where does it show up in the response?**

It comes back as an HTTP 400, with the code at `error.details.error_code: "workflow_run_open"`. The trigger is an attempt to archive a thread that belongs to a dynamic workflow run while that run is still open. There is one exception: if the server has already archived that thread, you don't get this error.

The simplest handling is to avoid the call. In Managed Agents (beta), the server archives every run thread itself, at the latest when the run ends. Any thread with a non-null `workflow_run_id` belongs to a run, so your archiving logic can skip it.